**Q: We have one app on Claude Haiku 4.5 and another on Claude Sonnet 4, both heading to Claude Sonnet 5.6. Is the list of beta headers to delete the same for both?**

A: It overlaps, but the Claude Sonnet 4 list is longer. Claude Sonnet 5.6 doesn't need these two headers, so remove them from both apps (and from any code on Claude Sonnet 4.5):

- `context-1m-2025-08-07`
- `interleaved-thinking-2025-05-14`, because adaptive thinking runs between tool calls automatically

The Claude Sonnet 4 app should also drop `output-128k-2025-02-19` and `token-efficient-tools-2025-02-19`. One more header needs a replacement in either app: swap `fine-grained-tool-streaming-2025-05-14` for `eager_input_streaming: true` on each user-defined tool that needs it.